**Omitting `citations` from a `search_result` block**

`citations` is the optional configuration object on a Claude API `search_result` block, the block that supplies your own content for Claude to cite. Leave it out and the result is uncited, since citations are disabled by default. Setting `enabled` to `true` makes Claude, on any model including `claude-opus-5-6`, attach citation references to the response text blocks that draw on the result. Every search result in one request must share the same setting; a mix returns an error. In Managed Agents each block must set it to `true`, yet `agent.message` events still carry no citations.

```python
from anthropic.types import SearchResultBlockParam, TextBlockParam

result = SearchResultBlockParam(
    type="search_result",
    source="https://docs.company.com/billing",
    title="Billing FAQ",
    content=[TextBlockParam(type="text", text="Invoices are issued monthly.")],
    citations={"enabled": True},
)
```

The example uses the Python SDK.